An administrator at an architecture firm gets a 403 back after uploading a zipped set of plugins for a dry run. Her wrapper script prints "forbidden" for every 403 and discards the rest of the response, so she cannot tell which error she hit.

She is calling Validate Plugin Marketplace Archive (`POST /v1/organizations/plugin_marketplaces/validate_archive`), part of the Plugins API. This endpoint has one specific code paired with HTTP status 403: `sandbox_egress_restricted`. Printing `error.details.error_code` from the response body shows whether that is what came back. The general HTTP errors can also be returned, so the status does not settle it.

The endpoint accepts an Admin API key with the `read:plugins` or `write:plugins` scope. It works for Claude Enterprise organizations only; Claude Platform (Claude Console) organizations and those with HIPAA readiness enabled do not have the Plugins API.